A consultant reviewing a colleague's new plugin wants to check that its subagent, its automatic checks and its service connection were each written and placed properly.

The implementation guidelines in the create-cowork-plugin skill, from Anthropic's knowledge-work-plugins repository, give her the criteria. An agent needs a description containing `<example>` blocks that show its triggering conditions, plus a system prompt in the markdown body. The configuration for hooks, which run automatically on events, belongs in `hooks/hooks.json`, and prompt-based (LLM-driven) hooks are preferred for complex logic. MCP configs, which define connections to external services, go in `.mcp.json` at the plugin root. Any environment variables they require are to be documented in the README.